Running code on Netlify involves serverless functions and edge functions, while data can live in Blobs object storage or in Netlify DB, the managed Postgres offering. A project may also touch the Image CDN, forms, caching, configuration, the CLI and deployment, framework adapters and the AI Gateway. Every one of these areas is covered by the skill references in one plugin for Claude Code, Netlify Skills, as its marketplace listing states.